Kenji teaches piano and enrolls new students with the same lesson agreement each term. He keeps a reusable version of it and wants to know whether Claude can work from that version, either to produce a document or to send it out for signing.

The Lumin plugin for Claude, listed on the Claude marketplace, has tools for this. Its template tools are `lumin_get_templates`, `lumin_get_template_details` and `lumin_generate_document_from_template`. The last of these matches an ability in the plugin's listing: generating documents from the user's Lumin templates. A fourth tool, `lumin_send_signature_request_from_template`, sends a signature request from a template. The listing gives the purpose as "reusing your standard templates without starting from scratch." For Kenji, a lesson agreement kept as a Lumin template can be the starting point for both a generated document and a request for a signature.